**Being asked for `/login` in Claude Code despite an existing API key**

A developer on a managed machine may be prompted to run `/login` even though an API key or a claude.ai login is still present. Claude Code 2.1.261, released September 4, 2026, made certain machines disregard those leftover credentials, while leaving sessions on Bedrock, Vertex AI and Foundry as they were. The machines concerned are those whose managed settings pin `forceLoginMethod: "gateway"`.